**Four thinking types ahead of the first tool call**

Thinking type determines what the Claude API produces before Claude's first tool call in a turn.

| Type | Ahead of the first call |
| --- | --- |
| Extended (deprecated) | Thinking always appears |
| Adaptive | Thinking appears when the request calls for it |
| `"between_tools"` | No reasoning |
| `"disabled"` | No thinking |

Only extended thinking is unconditional at this point, and it is deprecated. Adaptive thinking makes the reasoning depend on the request.